**What can't an end customer's reviewers see under EFS on Bedrock?**

Two parts of the platform's request are left out of their transcripts. If a customer of a company serving Claude through Amazon Bedrock holds the bucket and key for Enterprise Frontier Safeguards (EFS), that customer's reviewers work without the platform's tool definitions and without its system prompt. Anything the customer's users wrote would be invisible to those reviewers if the platform inserted it into that omitted text. For this reason, users' content stays out of the system prompt.